`sandbox.excludedCommands` entries run commands outside Claude Code's Bash sandbox, but certain git paths can keep a call inside. This applies to `git clone`, `git init`, `git worktree add`, `git worktree move`, and `git bundle create` when a path argument is absolute, starts with `~`, or contains a `..` segment. Under a `git *` entry:

```bash
git clone <url> vendor/lib   # runs outside the sandbox
git clone <url> ~/tools      # stays sandboxed
```

A clone writes a whole tree of files, possibly executable ones, wherever its destination path points.